The `multiagent` block configures delegation for a Claude Managed Agents (beta) agent: its roster of subagents, its advisor and its dynamic workflows, which are runs the agent writes and starts itself. When the agent is written as an `ant apply` agent file, this block belongs in the file's YAML frontmatter. Its keys and values are the same ones the API request takes, so only the syntax changes from JSON to YAML:

```yaml
---
multiagent:
  type: multiagent_20261001
  workflows:
    type: enabled
---
```

The snippet shows only the `multiagent` part of the frontmatter.